**Q: A colleague told me Zoom's `chat_channel:read:member` is tied to just one API call. That sounded too narrow for a channel scope. Was she right?**

She was. The classic OAuth scope `chat_channel:read:member`, described as "View team chat channels as a member", has a single associated API: List the members of a mention group. That is how it appears in the classic scopes reference of the Zoom plugin in Anthropic's knowledge-work-plugins repository. APIs such as Get a channel or List channel members are not listed under it; they appear under other scopes, including `chat_channel:read`. List the members of a mention group is also listed under `chat_channel:read` and `chat_channel:write:admin`.